A user who asks who or which GoHighLevel contacts match something needs a search, and sometimes a segment with a count. The criteria can be a tag, city, source, owner or date, a name, phone or email, or one of the user's own fields. Within MakeBox AI's Contact Manager for GoHighLevel plugin for Claude, these requests go to the skill named `find-contacts`.